**Q: Checkouts are flowing again and the incident thread has been quiet for a day. Under the On-Call Kit's approach, that's enough to flag the incident as stale, right?**

Not necessarily, and the fictional web-shop example in Anthropic's oncall-kit repository shows why. INC-368 was flagged stale on the evidence "checkouts flowing again, thread quiet a full day". It re-fired hours later when the processor's webhook delivery degraded while checkouts stayed healthy. The lesson went into `lessons.md` and the staleness rules of `ONCALL.md`: a healthy proxy proves only the path it measures. If the incident's specific symptom isn't something your checks would surface, hold off on the stale flag and say why.